**Clearing under the hidden-comment refusal**

Clearing an attestation does end the refusal that claude.ai's Security posture page gives when your organization cannot see the attestation's comment. The price is twofold: the hidden comment is deleted with no way to undo it, and an attestation that is still in effect ends. Contact your Anthropic account team before clearing, as the refusal message itself requests.